# Which plan and app do you need for Claude Docs, Slides, and Design?

**You want a doc, a deck, or a design.** Claude Docs, Claude Slides, and Claude Design are offered on Free, Pro, Max, Ultra, Team, and Enterprise plans. Enterprise is the plan with a condition attached: the three turn on by default on October 15, 2026. An Enterprise owner who wants them earlier can turn them on in Organization settings > Artifacts, at claude.ai/admin-settings/artifacts.

**You want design systems.** These are a beta feature, and their plan list is shorter: Pro, Max, Ultra, Team, and Enterprise. Free is not on it, even though Claude Design itself is available on Free.

| Feature | Free | Pro, Max, Ultra, Team | Enterprise |
|---|---|---|---|
| Docs, Slides, Design | Yes | Yes | On by default October 15, 2026; owners can enable sooner |
| Design systems | Not included | Beta | Beta |

**You want to edit an artifact.** Use Claude on the web or Claude Desktop, the two places where artifact editing is done.

**You rely on a keyboard or a screen reader and wonder whether a template changes how you reach the artifact.** It doesn't. An artifact opened from a conversation sits in a panel beside the chat, and the keys for moving in and out of that panel are identical for every new artifact, made from a template or not. The difference comes inside the editor, since each template's editor has keys of its own.